**CI/CD pipelines for DataRobot application templates**

A team working from a DataRobot application template may want a CI/CD pipeline built with GitLab or GitHub Actions, with infrastructure defined as code in Pulumi. Guidance for that setup is available in the Claude marketplace through the DataRobot Agent Skills plugin, which counts App Framework CI/CD among the areas it covers. The skill that holds this guidance is `datarobot-app-framework-cicd`.